A hospital network's IT lead has Claude models deployed in one Google Cloud location, and the networking team reaches Google through a private endpoint it set up last year. She needs the desktop app to send requests to the right place.

Claude Desktop on 3P, configured to use Claude models on Google Cloud's Agent Platform (formerly Vertex AI), has two string keys for this, both available since version 1.2581.0. She sets `inferenceVertexRegion` to the GCP region where her Vertex AI Claude models are deployed, such as `us-east5`. The `eu` or `us` multi-region and `global` are also accepted. For the private path, she puts the Private Service Connect endpoint in `inferenceVertexBaseUrl`, shown as **Vertex AI base URL** in the configuration window. That key is optional and only matters for organizations that use Private Service Connect. A value that a bootstrap server delivers for it is subject to user consent and origin pinning.